# Decision Guide: Which Struct Holds the Setting in the Zoom Video SDK for Linux?

Configuration in the C++ Zoom Video SDK for Linux is spread over several structs. Match the question to the struct.

**Is it needed to initialize the SDK?** Use `ZoomVideoSDKInitParams`. Its one required field is `domain`, set to `"https://zoom.us"`. Logging (`enableLog`, `logFilePrefix`) and indirect raw data access (`enableIndirectRawdata`) live here too. The `speakerTestFilePath` field is one level down, in the `ZoomVideoSDKExtendParams` struct that `extendParams` points to.

**Is it about raw data memory?** Stay in `ZoomVideoSDKInitParams`. There is one mode per media type, so video, share and audio are set independently:

```cpp
ZoomVideoSDKRawDataMemoryMode videoRawDataMemoryMode;
ZoomVideoSDKRawDataMemoryMode shareRawDataMemoryMode;
ZoomVideoSDKRawDataMemoryMode audioRawDataMemoryMode;
```

**Does it identify the session or the user?** Use `ZoomVideoSDKSessionContext`, the argument of `joinSession`. Always supply `sessionName`, `userName` and the JWT `token`; `sessionPassword` may be omitted.

**Does it decide how the user starts out?** Use the option structs nested in the session context. To begin with video on, set `localVideoOn` in `videoOption` (`ZoomVideoSDKVideoOption`). To connect to audio or start muted, set `connect` or `mute` in `audioOption` (`ZoomVideoSDKAudioOption`).

**Is it a live stream destination?** Use `ZoomVideoSDKLiveStreamParams`, with the RTMP URL in `streamUrl`, the stream key in `streamKey` and the broadcast URL in `broadcastUrl`.

**Is it about sharing?** Use `ZoomVideoSDKShareOption`, which has two bools, `isWithDeviceAudio` and `isOptimizeForSharedVideo`.